**Permission decisions in Claude Code, versions 2.1.203 to 2.1.207**

Claude Code is an agentic coding tool that runs commands and handles git workflows for the user, so its permission modes determine which actions go ahead and which wait for a person. Several releases in this range adjusted that boundary.

Auto mode gained two safeguards in 2.1.205. A new rule blocks tampering with session transcript files, and the mode now asks before running `rm -rf` on a variable whose value it can't resolve from context. The release also changed background task notifications so that they state explicitly that no human input has occurred. The purpose is to prevent fabricated approvals inside a transcript from being acted on.

Two releases later, auto mode reached more users. In 2.1.207 it became available on Amazon Bedrock, Vertex AI and Foundry with no need for the `CLAUDE_CODE_ENABLE_AUTO_MODE` opt-in, and the `disableAutoMode` setting switches it off.

Git operations moved in both directions in 2.1.206. The `/commit-push-pr` command was loosened: besides `origin`, it auto-allows `git push` to the repository's configured push remote, which means `remote.pushDefault`, or the sole remote when only one is configured. `EnterWorktree` was tightened, and asks for confirmation before entering a git worktree outside the project's `.claude/worktrees/` directory.

Manual permission mode received a visual marker in 2.1.203. A grey ⏸ badge appears in the footer while that mode is on, which keeps the active mode always visible.